An operations director named Henrik is about to add AI agents to his procurement group, and he has started a homemade checklist of what to settle first. So far it is a jumble of questions: who does what, what the group is aiming for, how fast to proceed, and what the agents should be able to see.

The Claude Academy course "Building Effective Human Agent Teams (Beta)" gives him a framework for that list. It names four principles of healthy human-agent teams:

1. Clear roles
2. A written north star
3. Gradual release
4. The right information access

Applying these four principles is one of the stated outcomes of the course, so Henrik learns to put them to use with a team. The beta course runs 45 minutes across 5 lessons and requires no technical background.